Multi-step processes, workflows specific to one company, and process automation can each be captured whole in a Claude Code plugin skill. Code review, deployment and testing are the illustrations, stored under `skills/` as `code-review-workflow`, `deployment-workflow` and `testing-workflow`. Anthropic's plugin-dev plugin documents this in the plugin-structure skill's `component-patterns.md` reference, where the pattern is named workflow-based organization of skills.